A lab with its own methods is not limited to the skills that come with Claude Science, Anthropic's research app. Wrapping an internal API a single time makes it available to all future sessions, a custom specialist can be built without leaving a session, and any pipeline that works can be kept as a reusable skill. Anthropic sums up this arrangement by calling the catalog "opinionated but open."